`platform.claude.com/keys/workload-identity?tab=history` is the address of the Claude Console's authentication history page, the place to learn why a Workload Identity Federation (WIF) token exchange was denied. It is needed because the failure response from the exchange is opaque: a `401` `authentication_error` whose message is `Authentication failed`. A developer whose Google Cloud workload gets that response while trading its identity token for a Claude API access token can read the deny reason on this page.